**Oops. I cleared a coding conversation in the Claude desktop app by accident, and then I quit and reopened the app. It's gone for good now, isn't it?**

No, a restart doesn't cost you the conversation. The Claude desktop app lets you undo a mistaken clear of a coding conversation and get it back, and the undo remains possible even after you have restarted the app. Anthropic shipped this in the week of December 7–11, 2026, and listed it among the developer changes in its changelog post of December 12, 2026.